Anthropic keeps the data of every Claude Managed Agents session, prompts and responses included, so a session cannot qualify for Zero Data Retention. This holds even in a workspace set up with customer-owned storage, and only some of those workspaces can run sessions in the first place. Session data lies outside the coverage of Enterprise Frontier Safeguards (EFS), the beta offering whose support for Managed Agents is partial.